**I'd like to alert our admins whenever someone edits Claude's settings in a Slack channel. Can I just watch `updated_at` on the Claude Tag channel object and fire when it goes up?**

That would produce false alerts. In the beta Claude Tag API, `updated_at` is the date-time when Claude Tag's record of the channel last changed. It moves on every change to a setting, but it can also move when something that no response holds changes. A later value therefore means "read the channel again", not "a setting changed". Re-read the channel and compare its `settings` with your previous copy before alerting.

The timestamp also has a blind spot: attaching or detaching a Bundle does not by itself move `updated_at`, so it cannot be used to detect those changes.